On Monday, Kwame switched on Claude's pull request helper for his nonprofit's small development team. By Wednesday a volunteer developer reports that nothing has happened on any of their GitHub pull requests. Kwame returns to the **Claude Ship** page at https://claude.ai/admin-settings/claude-ship and finds this message:

**PR Steward is on but not watching any repositories yet.**

PR Steward is the Claude feature that watches GitHub pull requests, and the message names the missing step. The feature is on, but it has no repository to watch. Kwame needs to turn on PR Steward for a repository, starting with the one his volunteers use.

If that repository is missing from the list when he clicks **Add**, he goes to **Organization settings > Git providers**, installs the Claude GitHub App on his GitHub organization, and includes the repository.